How does Claude learn that a browser is available? A developer of a scholarship-deadline tracker has a provider's driver object in hand and is hunting for a method that converts it into a tool definition.

No conversion is needed. With the browser toolset, in beta in Anthropic's Python and TypeScript SDKs, the driver instance (the object that operates the browser) is itself the `tools` entry for the tool runner, which runs the agentic loop. In Python, where `client` is `Anthropic()` and `browser` is the driver:

```python
runner = client.beta.messages.tool_runner(
    model="claude-opus-5-6",
    max_tokens=1024,
    tools=[browser],
    messages=[{"role": "user", "content": "Open example.com and tell me its heading."}],
)
```

TypeScript follows the same shape with its own spelling: the call is `client.beta.messages.toolRunner({...})` and the option is `tools: [browser]`.